"It's only a typo in a button label," reasons a laundromat-payment app's agent, and it edits the file unreviewed. The developer wants a fixed gate before any change, with no judgment about how hard the job looks.

The advisor tool (beta header `advisor-tool-2026-03-01`) lets an executor model consult a stronger advisor, and two of Anthropic's prompt blocks for it, the Claude Haiku 4.5 coding block and the Opus checkpoint, end with that gate:

```text
Hard rule: your first write_file, edit_file, or state-changing bash call on a task must be preceded by an advisor call in the same or an earlier turn. Read-only orientation commands (ls, cat, grep, find) are not state-changing. This is a checkpoint, not a difficulty judgment. It applies to one-line edits too.
```

The agent may `grep` for the label freely, then must consult before the edit. The Haiku block is for predominantly coding or write workloads, and the Opus block belongs only where under-calling has been observed.